A DevOps engineer at a fintech startup wrote the company's configuration endpoint to mint a fresh gateway credential on every call. Now his updates never reach employees who keep Claude Desktop open, and the app offers them no prompt to restart.

The endpoint is a bootstrap server, and a running Claude Desktop app accepts a change from it only when two background re-checks in a row agree. A response that differs on each request never agrees with the one before, so the app applies none of the changes until it relaunches. The desktop log, `main.log`, confirms the diagnosis with this line:

```
served configuration changed again before it was confirmed
```

To let changes through, the server should return the same values across consecutive requests. A difference in `expiresAt` alone is harmless, because it counts as unchanged.